**Resending a long prompt after a server failure**

A long prompt does not need to be pasted twice when Claude Code reports a 500 server error. The conversation keeps the original message, so after waiting a minute you can enter `try again`. It also helps to look for an active incident at status.claude.com or on whichever provider status page the error names. For a failure that continues while no incident has been posted, Anthropic can investigate using the request details, which you send with the `/feedback` command.